**Requiring approval before Claude deletes a memory note**

In Claude Desktop on third-party (3P), version 20.12914.0 or later with sessions on the device, a user's request in a chat or task to forget a detail can make Claude remove the note containing it, permanently and with no approval prompt. Scheduled tasks don't give Claude that ability. An administrator who wants a prompt before such a deletion uses `builtinToolPolicy` and sets `Write` to `"ask"` and `Edit` to `"ask"`; setting only one of the two isn't enough.